Procurement staff at a construction company have a sticky note on their monitors reminding them to turn down Claude's thinking setting before routine vendor comparisons. Half of them forget.

Their Claude Enterprise admin can replace the note with a default effort level. Effort level is how much thinking Claude applies to each response, and higher levels consume more tokens. An admin can set a default effort level for a role's default model, so new conversations start at the chosen level, either Anthropic's recommended default or a specific level. The setting is at Organization settings > Roles > select a role > Models tab.

The default can't be higher than the effort cap for that model, which is the maximum level the role's members may select. The same tab has the "Always start with the default model and effort level" switch, and members can still change both within a conversation.